**`ANTHROPIC_API_KEY` for tenants who bring their own key**

`ANTHROPIC_API_KEY` in the `env` option is where a tenant's own key goes in a Claude Agent SDK deployment. In TypeScript, place it after the `...process.env` spread. Refuse a blank key before calling `query()`, because a session can run on one of your credentials when the tenant's key is empty or whitespace-only. The same can happen when a credential such as `ANTHROPIC_AUTH_TOKEN` ranks higher in authentication precedence.

```typescript
declare const tenantKey: string;

if (tenantKey.trim() === "") throw new Error("Blank API key");

const options = {
  env: { ...process.env, ANTHROPIC_API_KEY: tenantKey },
};
```